An accountant who automates reports with Claude Code received a plugin folder from a coworker. She uses it daily and has been typing `claude --plugin-dir` with the path every morning, since that flag lasts for one session only.

Claude Code can load it permanently without any marketplace (a catalog for installing plugins by name). She moves the whole plugin directory under `~/.claude/skills/`, making sure its `.claude-plugin/plugin.json` file comes along. From then on, Claude Code loads the plugin at startup in every session, and she no longer needs the flag.

This doesn't work if her administrator has blocked skills-directory plugins. The copy also receives no automatic updates: it stays the version her coworker sent until she gets a newer one.